**My app has both a `canUseTool` callback and a hook on permission requests. If the hook crashes with blocking turned on, is the block guaranteed?**

No, it depends on timing. For a Claude Agent SDK `PermissionRequest` hook whose matcher sets `onFailure: "block"` (`on_failure="block"` in Python), the block counts only if it arrives before your `canUseTool` callback answers. Once `canUseTool` has answered, a block from the failed hook no longer counts.

This makes `PermissionRequest` one of the events that don't always block with the option set, so don't assume every failure of that hook stops the action. The option itself, which makes a failed callback block the action, requires TypeScript Agent SDK v0.3.317 or later, or Python Agent SDK v0.2.177 or later.